A bookkeeping agent's harness tidies up as it runs: it shortens old messages and occasionally refreshes the system prompt. On the Claude API, the developer sees cache misses, and some requests are rejected outright.

On Claude models that run the preserved-thinking check, each thinking block (the model's recorded reasoning from an earlier turn) is tied to the conversation that produced it. An edit to `system`, `tools` or earlier messages invalidates that reasoning as well as the prompt cache, and where the check is enforced the request is rejected by default. The edits that invalidate thinking are the same ones that restart the cache, so one discipline protects both: keep `system` and `tools` fixed for the session and treat `messages` as append-only. Which models are checked changes with releases and is listed at `https://platform.claude.com/docs/en/build-with-claude/preserved-thinking/prefix-checks.md`.